**Surely "limited" networking in a Claude Managed Agents cloud environment rules out MCP servers? My Java agent needs one.**

Limited networking can still permit them. In the Java SDK's beta API, network access is set through `.networking(...)` on the `BetaCloudConfigParams` builder. The limited option, `BetaLimitedNetworkParams`, has one switch for MCP servers and another for package managers:

```java
var config = BetaCloudConfigParams.builder()
    .networking(BetaLimitedNetworkParams.builder()
        .allowPackageManagers(true)
        .allowMcpServers(true)
        .build())
    .build();
```

With both set to `true`, the environment keeps limited networking while allowing package managers and MCP servers. Pass `config` to `.config(...)` on `EnvironmentCreateParams.builder()`, then give the built params to `client.beta().environments().create(...)`.